The owner of a language-tutoring business gets steady visits to her website, but most readers leave without a way for her to reach them again. She would like to collect contact details from interested visitors and send follow-ups to the ones who agreed to hear from her.

The SEO & GEO & AEO Optimizer - Automations.app plugin, available on the claude.com marketplace, includes guidance for Poptin that addresses this. According to the plugin's listing, the Poptin guidance helps capture leads, meaning prospective customers, and follow up with opted-in subscribers, that is, people who chose to sign up. The listing describes this part as optional, so she can use it or leave it aside. It sits alongside the plugin's main offering of 19 skills for technical SEO, GEO, AEO and AI search readiness.